Where should a client state which actions it wants when a coordinator agent and several subagents share one Claude Managed Agents (beta) session and the server is deciding on tool calls? The answer is the primary thread. Two things sent there register as intent: the wording of `user.message` events and the description inside a `user.define_outcome` event. This rule belongs to the `auto` tool permission. One caution applies: the rest of the session's text stays readable to the server and can shift a decision, even in favor of letting a call run.